An operations lead at an accounting firm with branches in several countries is comparing ways for staff to fax documents once the old hardware is retired. Before proposing one to the partners, she wants to know who already uses it and how widely.

The Claude marketplace listing for Fax.Plus, a plugin that brings cloud-based fax to Claude, speaks to both points. It describes Fax.Plus as "Trusted by healthcare, legal, and financial teams in 180+ countries" and says that it "handles compliant document transmission without a fax machine."

In her proposal she can quote those words as the listing's own claims about Fax.Plus. The listing names three sectors and gives the figure of 180+ countries, but it does not name the countries or say which rules or standards "compliant" refers to.